**Near-match and retired issuers are refused**

Two issuer URLs can be identical except for their path, and a Claude connector's authorization server must treat them as different: registering one does not make the other trusted. Past registration doesn't count either, so once a customer's workspace (its tenant in the developer's product) removes or replaces an issuer, assertions from the old one get rejected. These refusals, along with rejecting any issuer that no workspace registered, apply to the `iss` claim of identity assertions, the signed JWTs used in Enterprise Managed Auth on Claude Team and Enterprise plans.